**Nesting a Claude API session event under a named span in Ruby**

Suppose a step in your Ruby code summarizes issues by sending a session event through the Anthropic SDK's beta method `client.beta.sessions.events.send_`, and you want the call to appear under that step in your OpenTelemetry trace. Wrap it in a block that opens a span of your own with a descriptive name. The method for this on your OpenTelemetry tracer is `in_span`.

```ruby
tracer.in_span("summarize_issues") do
  # ... send the session event ...
end
```